`environments.create` and `sessions.create`, both under `client.beta` in the Python SDK, are the two calls for putting a cloud environment to work in Claude Managed Agents (beta). The first defines the sandbox configuration and deserves a unique, descriptive `name`. The second receives that environment's ID as a string, alongside the ID of an existing `agent`.

```python
environment = client.beta.environments.create(
    name="python-dev",
    config={
        "type": "cloud",
        "networking": {"type": "limited", "allow_package_managers": True},
    },
)

session = client.beta.sessions.create(
    agent=agent.id,
    environment_id=environment.id,
)
```